Metrics from the Claude Code Analytics API can be exported and set beside figures for other AI coding tools, such as Copilot and Cursor. This AI tool comparison is one of the API's common use cases. The Claude Code side of the comparison can draw on daily counts of sessions, lines added and removed, commits, pull requests, accepted and rejected tool proposals, and estimated cost. The API itself tracks only Claude Code usage on the Claude API.